**Claude Enterprise seat**

The Claude Enterprise seat is the single seat type that takes the place of the Standard and Premium seats on Claude Enterprise. Anthropic is retiring both of those older seat types. Usage on the Claude Enterprise seat is billed at API sticker price, so the plan moves to a consumption model built on one seat type instead of two tiers.